**Q: My script logs only the HTTP status when a skill version upload to the Claude API fails. I figured the status alone tells me what went wrong. Is there more to look at?**

The status alone often can't identify the error, because five of this endpoint's error codes share HTTP status 400. When the beta Create Skill Version endpoint (`POST /v1/skills/{skill_id}/versions`) returns one of its specific errors, the response body names it in `error.details.error_code`. Log that value along with the status. It will be a code such as `storage_quota_exceeded` (HTTP 400) or `cmek_context_unavailable` (HTTP 503).

Your handler also needs a fallback. Like any Claude API method, Create Skill Version can return the general HTTP errors in addition to its own specific codes.